Rewriting an elevator-maintenance dispatcher from C# into Go, an engineer finds that the authentication settings for its Claude-written job summaries look almost the same in both languages but not quite. Both versions use the beta client for Claude Platform on AWS.

The C# version uses `AnthropicAwsClient`, configured through the `AwsClientOptions` properties `ApiKey`, `AwsAccessKey`, `AwsSecretAccessKey`, `AwsProfile` and `AwsRegion`:

```bash
dotnet add package Anthropic.Aws
```

The Go version creates its client with `anthropicaws.NewClient()` and spells the same five settings `APIKey`, `AWSAccessKey`, `AWSSecretAccessKey`, `AWSProfile` and `AWSRegion`:

```bash
go get github.com/anthropics/anthropic-sdk-go/v2/aws
```

The port is a matter of capitals: `Api` becomes `API` and `Aws` becomes `AWS`. A dispatcher that named a profile and a region through `AwsClientOptions.AwsProfile` and `AwsClientOptions.AwsRegion` sets `AWSProfile` and `AWSRegion` in Go.